In a 3D-print farm, an agent calls tools for minutes at a stretch with no human typing anything. The operator wants to tell it that printer 6 went offline, but assumes an operator notice has to wait for a real person's message.

It doesn't have to wait. In the Claude Messages API, a mid-conversation system message (a `role: "system"` entry in `messages`) may follow a `user` turn, and a `user` message holding `tool_result` blocks qualifies as one. The loop can deliver the tool results, append the system message, and then request Claude's next turn.

The slot to avoid is one step earlier. A system message with content that lands after an assistant `tool_use` block but before the `tool_result` answering it returns a 400 error. If the printer fails while a tool is running, the app queues the notice until the results are in `messages`.